A freelance developer's Zoom listener has grown into a long chain of if-statements, one per kind of message, and anything unexpected vanishes silently. She wants something easier to extend.

The WebSockets event reference in the Zoom plugin, a partner-built Claude plugin in Anthropic's knowledge-work-plugins repository, shows a JavaScript dispatch pattern. An `eventHandlers` object maps event names such as `'meeting.started'` or `'recording.completed'` to functions. One message listener parses each message, looks up the function by the `event` field, and passes it the payload:

```javascript
ws.on('message', (data) => {
  const event = JSON.parse(data);
  const handler = eventHandlers[event.event];
  
  if (handler) {
    handler(event.payload);
  } else {
    console.log(`Unhandled event: ${event.event}`);
  }
});
```

Supporting a new event means adding one entry to `eventHandlers`. An event with no entry is logged as unhandled, so she sees it instead of losing it.